**`key_name` format in `external_keys.create`**

`key_name` is the Cloud KMS path that identifies a key when a platform registers it with Anthropic for Enterprise Frontier Safeguards (EFS, beta) on Google Cloud. In the Python SDK it sits in `provider_config` beside `"type": "gcp"`:

```python
client = anthropic.Anthropic()

external_key = client.organization.external_keys.create(
    display_name="efs-google-cloud-us",
    provider_config={
        "type": "gcp",
        "key_name": "projects/KEY_PROJECT_ID/locations/LOCATION/keyRings/KEY_RING/cryptoKeys/KEY",
    },
)

print(external_key.id)
```

The printed `id` starts with `ekey_`. Keep it, because the data controls call takes it in `external_key_ids`. The call needs admin access from the `ant` CLI.